**One of my five async calls produced `tool_reference` blocks Claude needs. Must I abandon async tools for the whole conversation?**

Only that one call has to change. The Messages API rejects `tool_reference` blocks in a progress update or late result, and if you simply delete them, Claude never receives them.

Turn the affected call into an ordinary call instead. End it, replace its first result in `messages` with one final result containing only the `tool_reference` blocks, and remove its late results, dropping any `user` message left empty. Your other four calls can stay async, and the wait tool stays in `tools`. The edit invalidates the prompt cache from the first edited message on and can fail the prefix check if responses have thinking blocks. On a message thread, replay the edited conversation in a new create request.